Finding an item somewhere in one's own city and having it brought to wherever one happens to be, within minutes, is the purpose that the Glovo plugin claims for itself. It is offered in the plugins area of the Claude marketplace on claude.com. The listing sums up the service as "Anything delivered in minutes" and provides a button labeled "Add to Claude" for connecting it.